Returning from lunch, a communications specialist found Claude Desktop asking her to sign in, and she hesitated, afraid that her morning's conversation about a press release was gone. Her Claude for Government session had ended, which happens after a period of inactivity that her agency sets, but her chats stay on her computer. Reconnecting takes three steps:

1. Select the **Sign in again** button in Claude Desktop.
2. When the browser opens, finish signing in there.
3. Return to Claude Desktop, which reconnects.

If the app still isn't working after that, her IT help desk is the place to ask about it.